Priyanka is rewriting the parser for an old billing feed at an insurance broker. The current code treats the reply as a bare list of rows and crashes, so she needs the reply's real outer shape.

The feed is the legacy Claude Enterprise cost report, `GET /v1/organizations/analytics/cost_report`, called with an API key that has the `read:analytics` scope. A 200 response is a JSON object with five top-level fields:

- `data`: the time buckets for this page, oldest first.
- `data_refreshed_at`: a timestamp of the newest data refresh the request reads, or null.
- `has_more`: a boolean that says whether another page is available.
- `next_page`: an opaque cursor, or null when `has_more` is false.
- `organization_id`: the ID of the organization.

Her parser should read the object first and then loop over `data`. A new integration should target `GET /v1/organizations/analytics/cost` in the Usage and Cost Analytics API instead.